Picture a search loop on Claude Opus 5, run with thinking disabled, in which one reply contains what reads like a tool invocation in the middle of ordinary text. No search was executed, yet the turn ended normally. Because the loop carries that reply forward in its conversation history, the turns after it are influenced as well. This happens occasionally, and tool-heavy workloads encounter it the most. The cause is that Claude Opus 5 wrote the tool call as text and did not emit the structured `tool_use` block.